Staff tell Hannah, a site reliability engineer, that some tasks in the desktop app feel slow. She has been lining up log timestamps by hand to work out whether the time went to the model or to a tool.

Traces, a beta feature of the OpenTelemetry export in Claude Desktop on third-party (3P), give her that breakdown. The export includes no traces unless `otlpTracesEnabled` is `true`:

```json
{
  "otlpEndpoint": "https://otel-collector.example.com:4318",
  "otlpTracesEnabled": true
}
```

Chats, tasks, and Code sessions then record one trace for each user interaction, with spans for model requests and tool executions. Every event emitted during a span carries that span's `trace_id` and `span_id`, so Hannah can move from a slow span to the events that belong to it. The span structure may change while the feature is in beta, and metrics don't carry trace context.